A logistics company lets staff ask Claude about shipments through an internal MCP server, reached over an MCP tunnel in Claude Enterprise. The tunnel runs on two clusters, and the older cluster is being retired next month. The platform engineer worries that shutting it down means rebuilding the connector that dispatchers already use in claude.ai.

It does not. One tunnel can run on several clusters or hosts, each with its own install of the tunnel stack. The procedure for removing one cluster or host takes away that single install and leaves the tunnel and its connectors in place.

The procedure applies only while another install stays. If the retiring cluster were the last install of the tunnel, the engineer would remove the tunnel itself instead of following the single-install steps.